Root-based discovery and the default endpoint conventions survived Claude.ai's removal of its path-aware OAuth metadata fallback for Model Context Protocol (MCP) servers. A draft announcement in Anthropic's anthropics/claude-ai-mcp repository, effective January 8, 2026, says both remain unchanged. Root-based discovery is the lookup at `/.well-known/oauth-authorization-server`. The default endpoint conventions are these three paths:

```
/authorize
/token
/register
```